# Actions without a prompt, and their limits, in Claude Desktop v2.42304.0

Claude Desktop v2.42304.0 (2026-10-15) widened two things the app does without asking the user and narrowed what computer use may do. Administrators can read each as an action paired with a boundary.

**Plugin reinstalls on third-party (3P) deployments.** The release changed `claudeAiImport.automatic3pImport` to reinstall optional plugins without asking. The boundary has three parts: the user had switched the plugin on, it came from an optional `allowedPluginMarketplaces` entry, and that entry has the same source in the old and new organization. GitHub, git, and URLs on any host qualified, rather than only the gateway or bootstrap origin. Computers that moved organizations before this version were included at their first launch with it.

**Sandbox commands in Chat on 3P deployments.** The file-analysis sandbox (`chatAdvancedFileAnalysisEnabled`) gained network access to the hosts in `coworkEgressAllowedHosts`, useful for installing packages. Its commands run with no approval prompt, matching Cowork. The list is the boundary. The sandbox previously had no network access by default, and it still has none when the list is absent or empty.

That list had itself changed two days earlier. From v2.37337.1 (2026-10-13), 3P deployments no longer had `api.anthropic.com` or the hosts of the inference provider, gateway, and OTLP collector added to it automatically. Admins add them when agents' shell commands, web fetches, or http hooks call them.

**Computer use in Cowork on macOS.** Here the release removed abilities. Computer use stopped saving files into hidden or protected folders, such as Homebrew's folders and shell start-up locations, and stopped assigning documents a hidden or otherwise protected name.